A HubSpot lead whose company size fits the ideal customer profile (ICP) but whose industry is unknown earns 15 points. The reverse case, a matching industry with an unknown size, earns 12. Both attributes matching the ICP brings the maximum of 25, while a lead for which neither matches, or for which both are unknown, receives 5. These four values make up the company fit table that the lead-triage skill in Anthropic's Small Business plugin uses when scoring leads.